**Q: HR changed one paragraph in the handbook PDF we uploaded for Claude. I assumed I could overwrite the stored copy and keep the same ID. Which call does that?**

There isn't one, because a file uploaded to the Files API in the Claude API can't be edited. When the content changes, even by a paragraph, you upload the new version as a new file, and that file has its own new file ID.

In the Anthropic Python SDK, this means calling `client.files.upload()` with the revised PDF and saving the `id` from the result. Your requests then need to send that new ID. Switch them over before you delete the old handbook, since a request that uses the old ID fails once that file is gone.